When an answer from Claude is important, it helps to request it in a form that can be checked, such as one that lays out the assumptions behind it. This works because the phrasing of a question alters the route by which Claude reaches its reply. Claude Academy teaches the principle in a 5-minute lesson on asking for answers you can validate, part of AI Fluency for Scientists (beta).